**Reloading the window in the middle of a task**

Anselm needs to reload his VS Code window, but Claude is partway through updating a set of configuration files. He usually waits, or prepares a message reminding Claude where it left off.

The Claude Code VS Code extension handles this case with `claudeCode.continueAfterReload`. When the setting is on, Claude continues the step that was interrupted once the session is restored after a window reload. It defaults to `true` and requires extension v2.1.274 or later, so on a qualifying version Anselm has nothing to configure and can skip the reminder message.

Another developer might prefer that Claude not carry on with the interrupted step after a reload. That person searches VS Code's settings for `claudeCode.continueAfterReload` and turns it off.